**Comparison: breakdown-to-next-report with and without a CMMS connector**

Chain 4 of the Claude for Manufacturing plugin is the breakdown-to-next-report skill, whose members are `breakdown-diagnosis` and `daily-production-report`. It can read from a CMMS (computerized maintenance management system) connector such as Limble, but the default is that Limble isn't included or that no connector is live.

| | Connector live | No connector (default) |
|---|---|---|
| Maintenance history in step 2, reading the evidence | Live tickets | A scheduled export |
| Real-time character | Kept | Lost, since a nightly export lacks the tickets closest to the breakdown |
| Steps downstream | As designed | Unchanged; the chain runs end to end |

Without a connector, step 2 is satisfied by any one of three cheap mitigations: the technician describes recent work in conversation, work orders for the asset are pasted or uploaded, or the technician triggers an on-demand export.

The output is the same list in both cases. It holds the ranked candidate causes with evidence and discriminating tests, the history cited for each, a plain statement of what sensor data showed, the PM (preventive maintenance) plan adjustment drafted for the planner, and the structured downtime record for the next report. A required figures block and the maintenance section of the Operations command-center page complete it. If the current PM plan is unavailable, the adjustment step remains but becomes a recommendation that begins by asking what today's interval is.

The chain has two metrics. MTTR (mean time to repair) belongs to `breakdown-diagnosis`. Downtime cost visibility belongs to `daily-production-report`, which on every run prices downtime against the configured cost-per-hour.